# Worked example: which preinstalled version will Claude Desktop run?

A team uses `sshHostProgramsPreinstalled`, so its Linux SSH hosts carry administrator-installed copies of the remote server and Claude Code. Devices run Claude Desktop 19.39161.1 or later with updates left on, which is allowed as long as each release's programs reach every host soon after the release.

**The rule.** When a host lacks the device's own version of a program, Claude Desktop picks the newest older version that it accepts. For Claude Code, the last number can be up to ten below the device's own, with 2.1.347 as the floor. For the remote server, the version must have shipped with a Claude Code version in that range. Claude Desktop 20.3155.0 through 20.12914.0 are an exception and accept 2.1.347 through 2.1.358, but plan for ten in later releases.

**The case.** Suppose a later release bundles Claude Code 2.1.372. Ten below is 2.1.362.

| Host | Installed Claude Code | Remote server | Result |
|---|---|---|---|
| A | 2.1.364 and 2.1.369 | shipped with 2.1.369 | Connects and runs 2.1.369 |
| B | 2.1.360 | shipped with 2.1.360 | Can't connect |
| C | 2.1.369 | shipped with 2.1.360 | Can't connect |

Host C fails because both programs need an accepted version. On B and C, the device also loses access to work that is already running.

**What the team does.** Host B shows why no release should be skipped: several releases together push a host out of range. Host A connects, but it may lack fixes, security fixes included, that the device already has. Its acceptance isn't guaranteed to last either, since a release carrying an urgent fix can refuse older copies and calls for installation at once. The team installs the new programs on all three hosts and leaves the old versions in place for devices that haven't updated.